Forty-five minutes, split 10, 15, 10, 5 and 5, is the meeting plan that Anthropic's Claude for Financial Advisors plugin shows for an invented household in its sample of `/pre-meeting` output, the skill that builds a client review prep document. Personal news and the clients' feelings come before any numbers. The longest slot goes to the quarter's results and the rebalancing question, followed by a planning opportunity (a Roth conversion), then open items, then next steps. This timed, numbered plan appears under "6. Proposed Agenda (45 min)" in the fictional Miller sample, `miller-demo.md`.